**`ANY` and `ALL` in Claude Approvals conditions**

`ANY` or `ALL` goes before the two list facts, `pr/authors` and `pr/approved_by`, in a condition in `.claude/approvals.yml`. Both words are omitted to test for an empty list, as in `"pr/approved_by = empty"`. `ALL pr/authors` suits a condition that makes the verdict (the rule's approval requirement) lighter, since with `ANY` one listed author relaxes the rule for everyone else's commits. `ANY pr/authors` suits a condition that makes the verdict stricter, since with `ALL` one unlisted author switches the condition off.

```yaml
    verdict: { claude: comments, seats: 2 }
    override:
      - { if: "ALL pr/authors = bot:dependabot", verdict: { claude: approves, seats: 1 } }
```